Sprint planning for a brewery's batch-notes assistant includes a card that reads only "AWS storage for Claude". The developer who picked it up wants to split it into tasks that can be estimated.

The card describes customer-owned storage for Enterprise Frontier Safeguards (EFS, in beta) on Amazon S3. It breaks into three resources, all created by the customer in its own cloud account:

1. The Amazon S3 bucket, which receives the workspace's data.
2. An encryption key, which encrypts the bucket.
3. Roles, which give Anthropic access to the bucket.

A fourth card can cover checking the result. Every time Anthropic assumes one of those roles, the account's logs record it, and Anthropic's calls can be seen in AWS CloudTrail. On Claude Platform, the finished bucket, key, and roles are then connected in the Claude Console.